To see every draft call log before anything reaches the CRM, end the request with "Do not submit. Show me everything for review before saving to Salesforce." Above that closing line, spell out four steps: find today's external meetings in Google Calendar while skipping internal ones, look up the attendees in Salesforce, create one activity log per call from your quick summary, and include next steps in each log. This is the shape of a sample prompt for logging sales calls with Claude in Chrome, the extension offered to all paid plan users.